**Q: MCP `subscriptions/listen`: what can go in the filter?**

The `notifications` filter, which tells the server what event types to send, has four fields in the Model Context Protocol (MCP) specification version 2026-07-28:

- `toolsListChanged` (`boolean`) requests `notifications/tools/list_changed` when tools change.
- `promptsListChanged` (`boolean`) requests `notifications/prompts/list_changed` when prompts change.
- `resourcesListChanged` (`boolean`) requests `notifications/resources/list_changed` when the resource list changes.
- `resourceSubscriptions` (`string[]`) lists resource URIs for which the client receives `notifications/resources/updated`.

None of the four is required. A field that you leave out counts as not subscribing to that notification type.